**Will people notice Claude getting slower once we roll Inference hooks out to the whole company?**

They'll feel whatever your server adds. With Inference hooks (Claude Enterprise only), enforcement adds the round trip to your AI security server, the HTTPS service that returns allow or deny verdicts, to the latency of every governed request in the organization.

Two options add more waiting. With **Validate tool calls** on, a response that produces a tool call frame also waits for its verdict. With file checks on, each checked upload waits for its verdict as well. Both waits apply in shadow mode too. Keep the verdict fast, and load-test the server before rolling it out to a large organization.